**`CLAUDE_CODE_PROVIDER_MANAGED_BY_HOST` and analytics**

`CLAUDE_CODE_PROVIDER_MANAGED_BY_HOST` is the variable used by host-managed deployments of Claude Code. Before version 2.1.126, such deployments automatically disabled analytics when running on Bedrock, Vertex or Foundry. Claude Code 2.1.126 (May 1, 2026) ended that behavior, and host-managed deployments stopped turning analytics off automatically on those three platforms.